**MCP elicitation**

Elicitation is a primitive that Model Context Protocol (MCP) clients can expose, and it allows servers to request additional information from users. Server authors find it useful when they want more detail from the user or want the user to confirm an action. A server requests user input with the `elicitation/create` method. In MCP version `2026-07-28`, elicitation requests are delivered through the Multi Round-Trip Requests pattern, which is how servers request input from the client.